**Q: I spend hours every month tagging the same kinds of crypto transactions by hand. If I hook Breezing up to Claude, how much of that sorting can it take on?**

The connector for Breezing, a crypto accounting product, lets Claude do three kinds of sorting work. It can categorize transactions by assigning accounts from your own chart of accounts, the list of accounts in your ledger. It can create rules for recurring patterns and apply them, which fits the repeated tagging you describe. It can also group trades and internal transfers. According to the Breezing listing in the Claude marketplace, every tool that changes data is flagged, so Claude asks you to confirm before it writes.